**Q: Which Foundry hosting option has the full Claude lineup, and what do I give up by using it?**

Hosted on Anthropic has it. Of the two hosting options for Claude in Microsoft Foundry, this one carries every Claude model available on Microsoft Foundry, whereas Hosted on Azure carries some Opus, Sonnet, and Haiku models. It is meant for workloads that need a model hosted only on Anthropic, or a feature available only when hosted on Anthropic.

What you give up is a deployment type. Hosted on Anthropic supports Global Standard and nothing else, so you cannot create a US Data Zone Standard deployment with it. That deployment type requires a model hosted on Azure. If none of the Anthropic-only models or features matter to you, Hosted on Azure is the recommendation for most workloads.